A second client has signed up with a maker of elevator-inspection report software, and the developer copies the first client's deploy command, changing only the bucket name and customer ID. The 20-character code in the command looks arbitrary, so he plans to reuse it.

That code is the `RoleDigest` of the Enterprise Frontier Safeguards (EFS) S3 template, and it belongs to one organization id, user profile ID and bucket name. With any other value, Anthropic cannot find the roles. It is the first 20 characters of a SHA-256 hash, matching `^[0-9a-f]{20}$`:

```bash
printf %s 'anthropic-efs:<OrganizationId>:<UserProfileId>/<BucketName>' |
  sha256sum | cut -c1-20
```

A Mac with no `sha256sum` can use `shasum -a 256`. Because this bucket has a `UserProfileId`, he must run this command. Without one, the hashed string is `anthropic-efs:<OrganizationId>/<BucketName>`, or the Claude Console's value can be used.